**Removing the sign-in left behind when browser sign-in is disabled**

Disabling **Allow Claude Code to sign in with the browser instead of the Entra broker** returns Claude Code to its switch-off behavior at each developer's next start. It does not revoke anything, so the sign-in that Claude Code saved earlier is still on every computer. Deleting it is a step for the developer, who opens a terminal and runs `claude auth logout`.